Forty thousand hiker reviews sit in a trail-guide app's database, waiting to be condensed into one summary per trail. The developer wrote a loop that calls Claude Opus 5 for one trail after another, and the cost estimate is more than the project budgeted.

The Batch API fits this backlog because its requests are 50% off the base price, on input and output alike. Claude Opus 5 normally costs $5 per million tokens (MTok) of input and $25 / MTok of output. Halved, those become $2.50 and $12.50.

Suppose the job reads 10 million tokens and writes 2 million. At base price that is $50 of input plus $50 of output, or $100. Submitting the same `claude-opus-5` requests through the Batch API instead of the loop brings the total to $50.